# Exercise: repair a Python call that returns 400 when marking a ZDR customer

**Setup.** A company building on the Claude API wants to offer zero data retention (ZDR) to an end customer, meaning one of its own customers. It does so by setting `efs_edc_20261119` in the `policy_attestations` of that customer's user profile. An engineer had just used the Python SDK's eligibility list methods, which send their beta automatically, and wrote this:

```python
import anthropic

client = anthropic.Anthropic()

profile = client.beta.user_profiles.update(
    "uprof_011CZkZCu8hGbp5mYRQgUmz9",
    policy_attestations={
        "efs_edc_20261119": {
            "type": "list",
            "eligibility_list_id": "elst_011CZkZEw1jJdr7oATSiWoB2",
        },
    },
)
```

What is missing, and what else could fail after the repair?

**Solution.** For this update, the SDK and the CLI expect you to pass the beta yourself, and a request without the header gets a `400`. Add one argument:

```python
    betas=["platform-efs-attestation-2026-11-05"],
```

Leave out any beta whose name starts with `user-profiles-`. The call maps to `POST /v1/user_profiles/{id}` and preserves the other `policy_attestations` keys. On success, `profile.policy_attestations` contains the mark.

**If it still fails.** A further `400` can mean that the `elst_` version was never published, that it has been retired, or that the organization has no access to the eligibility list. A `403` has two possible causes: the credential lacks the required role, or the organization can't mark end customers. In the second case, confirm that the terms were accepted and that the credential comes from the organization serving the end customers. A `503` means that Anthropic was unable to check access, so send the request again.

**Before running it.** The mark is a statement to Anthropic that eligibility was established as the company's terms require. Where the terms call for records, it also states that the company holds them, and Anthropic might audit them.